**Q: `/tasks` in Claude Code says "the server rejected this task's id; asking again…". Do I need to step in?**

Not for that one. It's a status message on an MCP task, a long tool call running as a job on an MCP server. For `the server rejected this task's id; asking again…` and for `status requests come back with errors; retrying…`, wait while Claude Code retries.

Action is needed for a different message: `status requests to server '<name>' came back with errors, and none succeeded in 300s`. In that case, check the MCP server's health or its logs. The job may still be running while any of these shows in `/tasks`, and the `300s` message stays on the entry even after contact returns.